Generating an unknown or newly added TRES Finance report begins with `availableReportTypes`, which supplies `exportType`, `entitiesType` and `llmDescription`. Claude then chooses a trigger query, reads its exact argument names and types with `introspect(<query>)`, may fetch a template with `build_query(<query>)`, and checks the assembled query with `validate_query`. It triggers with the four export parameters (timestamps only where the query exposes them), polls, fixes errors and re-triggers. At `DONE` it returns the link and records the recipe. These eight steps form Step 1b of tres-report-create, a skill in the TRES Finance plugin for Claude Code.